Section 7 (Third-Party Work) of the claude-code-playground Individual Contributor License Agreement v2.2 deals with work that is not the contributor's original creation. It permits the contributor to submit such work to Anthropic, PBC separately from any Contribution, the agreement's term for the contributor's own original work. The submission identifies the complete details of where the work came from and of any license or other restriction the contributor is personally aware of, including, but not limited to, related patents, trademarks, and license agreements.